**Two signals for one question: reading Claude's cache diagnostics**

Prompt caching on the Claude API reuses the start of a prompt when it is byte-for-byte identical to a recent request. Cache diagnostics, enabled by sending a `diagnostics` object on a Messages API request, compares the request with an earlier one named in `diagnostics.previous_message_id`. A response then carries two separate pieces of evidence. The `diagnostics` field answers whether the request changed. The `usage.cache_read_input_tokens` count answers whether the cache was hit. Read side by side, they point to where a problem lies.

For a turn that supplied a real `previous_message_id`, four combinations have a defined meaning. In the table, "`*_changed`" refers to a `cache_miss_reason` whose `type` is `model_changed`, `system_changed`, `tools_changed` or `messages_changed`.

| What `diagnostics` holds | `cache_read_input_tokens` | Conclusion |
| --- | --- | --- |
| `null` | High | Caching worked and the entry was read. |
| `null` | Low or zero | The two requests agree, yet no entry was available. Either it had expired or the prompt falls below the minimum cacheable length. |
| A `*_changed` reason | Low or zero | Something in the request moved. Repair whatever `type` names. |
| A `*_changed` reason | High | An uncommon case: the edit sits late in the prompt and an earlier `cache_control` breakpoint was still read. It deserves a fix, though the impact is low. |

The second row is the one most easily misread. A `null` result shows that nothing diverged before the last breakpoint, but it does not prove a hit, because the comparison looks at request structure independently of the cache outcome. The fourth row shows the opposite case, where a reported change coexists with a large cache read.